**`MCP_PUBLISHER_VERSION`**

`MCP_PUBLISHER_VERSION` is a job-level environment variable in the example GitHub Actions workflows that publish to the MCP Registry (currently in preview). It pins `mcp-publisher`, the registry's publishing tool, to one specific release; the examples set it to `v1.8.1`. To upgrade, change the variable deliberately to the intended release tag. Do not switch back to the mutable `releases/latest` URL.

```yaml
jobs:
  publish:
    env:
      MCP_PUBLISHER_VERSION: v1.8.1
```